# Debugging Log: Looking for a Star Rating's Range in the Outgoing Schema

**Setup.** A PHP service summarizes restaurant reviews through the Claude API with `claude-sonnet-5-6`. It uses structured outputs, the stable feature that returns schema-shaped JSON, and the Claude PHP SDK builds the schema from a model class containing these properties:

```php
#[Constrained(description: 'Stars awarded', minimum: 1, maximum: 5)]
public int $stars;

#[Constrained(maxLength: 200)]
public string $summary;
```

**Assumption at the start.** The developer believed that the API would enforce the range of 1 to 5 and the 200 limit.

**Finding 1.** The arguments of `#[Constrained]` fall into two groups of five, and the bounds are in the group that the API never receives as constraints.

| Sent in the schema, API-enforced | SDK-validated |
| --- | --- |
| `description` | `minimum` |
| `format` | `maximum` |
| `const` | `multipleOf` |
| `itemClass` | `minLength` |
| `minItems` (0 or 1 only) | `maxLength` |

**Finding 2.** Each argument in the right column goes through three operations. The SDK strips it from the schema before sending, appends it to the field's description, and compares the response with it afterward.

**Finding 3.** For `$stars`, the sent schema holds an integer plus a description. Claude learns of the range only as text in that description. The same handling applies to a declaration such as `#[Constrained(minimum: 0, maximum: 150)] public int $age;`.

**Resolution.** The class stayed unchanged. The team corrected its notes to say that the PHP SDK, running in the application, checks the rating range and the summary length, while the Claude API does not.